To skip pleasantries, a greeting-card verse writer in C# supplies the opening words of Claude's reply as the last item in the conversation it sends. The team switches the model to Claude Haiku 5.5, and every request comes back with HTTP 400.

The cause is that final item. Ending the `Messages` input with an `AssistantMessageParam` is called prefilling the assistant message, and Claude Haiku 5.5 does not support it. The same 400 is returned by Fable 5/5.1/5.2, Mythos 5/5.1/5.2, Opus 4.6+ and Sonnet 4.6+, so moving to one of those would not help.

The fix is to remove the trailing assistant turn so the input ends with the user's message:

```csharp
Messages = [new UserMessageParam { Content = "Write a four-line birthday verse." }],
```

To control the shape of the reply, the Anthropic C# SDK offers structured outputs through `OutputConfig.Format`.